A nightly cleanup script that walks through every stored file and removes the old ones adds nothing to a Claude Platform bill, and neither did uploading those files in the first place. Spending begins when a file's content goes into a message to Claude, where it counts as input tokens. That split, with free upload, list and delete operations and token billing for content used in messages, is how the Files API is priced.